**What should I hold constant, and what should I log, when timing Claude's effort levels against each other in Python?**

Hold everything constant except `effort`, the setting for how many tokens Claude spends on a response. Log output tokens, thinking tokens and elapsed seconds per level, with `time.monotonic()` around each Messages API call:

```python
client = anthropic.Anthropic()
prompt = "Replace this with a real request from your app."

for effort in ("low", "medium", "high", "xhigh", "max"):
    started = time.monotonic()
    response = client.messages.create(
        model="claude-opus-5-6",
        max_tokens=16000,
        output_config={"effort": effort},
        messages=[{"role": "user", "content": prompt}],
    )
    seconds = time.monotonic() - started
    details = response.usage.output_tokens_details
    thinking = details.thinking_tokens if details else 0
    output = response.usage.output_tokens
    print(f"{effort}: {output} output, {thinking} thinking, {seconds:.1f}s")
```

The model, the prompt and `max_tokens=16000` stay the same across all five calls. If you change `claude-opus-5-6` to a different model, delete any level it doesn't offer from the tuple.